To call a model and store its data, a self-hosted Claude Managed Agents server needs to reach its inference provider (the service answering model calls) and its database. If it obtains its model-call credential from a service, it also contacts the services that issue that credential. If the provider lists models separately, the server contacts the cloud provider's model-listing service too. All of these belong to the fixed set of destination types, outside which the server makes no connections.